**Q: I assumed that Claude Platform has a single "region" setting that covers both processing and storage. Is that how data residency works?**

No, there are two controls, and they are independent of each other.

Inference geo decides where the model itself runs. You choose it for each request with the `inference_geo` API parameter, or you set a default for the whole workspace.

Workspace geo decides where data is stored at rest. It also determines where endpoint processing happens, which includes work such as image transcoding and code execution. This one is not a request parameter: it is configured at the workspace level in the Claude Console.

Because the two are separate, sending `inference_geo` on a Messages API call affects model inference for that call and leaves the workspace geo as it was.